**What an MCP Tunnels gateway must be told, and what it assumes**

The gateway in MCP Tunnels (private beta) needs a listening address, a TLS certificate, its private key and a map of upstream servers. Those four required values are `listen_addr`, `tls.cert_file`, `tls.key_file` and `routes`. Left unset, logging runs at `info` (set by `log_level`, which also takes `debug`, `warn` and `error`), and graceful shutdown waits 30 seconds for in-flight requests (`shutdown_timeout`). The base domain that resolves prefix routes has no default value and comes from `tunnel_domain`.

```yaml
listen_addr: ":8080"
tunnel_domain: abcd1234.tunnel.anthropic.com
tls:
  cert_file: /data/tls.crt
  key_file: /data/tls.key
routes:
  search: http://search-mcp.internal:8080
```